**Security, reliability and integrity as AI adoption speeds up**

"Now that adoption seems to be moving so quickly, we're focusing on how to better guide its use and ensure its security, reliability, and integrity." This statement about artificial intelligence appears in Anthropic's customer story on the International Rescue Committee (IRC), which piloted health dashboards built with Claude Enterprise in Burkina Faso. Its speaker also said that much thought had gone into the best approaches and options for adopting AI and integrating it into the workplace. Both remarks come from IRC Measurement Advisor Banny Attiey.